**I'm writing a parser for the Claude API's List Tunnels response. What does the top level of the JSON contain, and how do I know I've reached the end?**

A response from `GET /v1/tunnels` has two fields:

- `data`: an array of `BetaTunnel` objects, one per tunnel, ordered by `created_at` descending.
- `next_page`: a string or null. A string is the pagination cursor for the next page, and null means there are no more results.

Type `next_page` as nullable, and use null as your stopping condition. While it holds a string, send that value as the `page` query parameter on the next request. Because the Tunnels API is in research preview (header `anthropic-beta: mcp-tunnels-2026-06-22` required), it may change without a deprecation period.